While reviewing a colleague's code, Gareth, a team lead at a logistics firm, sees their MCP server's public hostname written twice in a list. He suspects a typo, and he also wonders whether that list keeps strangers away from the tools.

```python
from mcp.server.transport_security import TransportSecuritySettings

security = TransportSecuritySettings(
    allowed_hosts=["fleet.example.com", "fleet.example.com:*"],
)
```

This is the MCP Python SDK's `allowed_hosts` setting, passed to `mcp.run()` as `transport_security=security`. It lists the server's public hostname, and the SDK refuses requests sent to any other name. The repeat is deliberate: the ending `:*` matches any port number, and the SDK's deployment guide says to list the public hostname both with and without that ending. The setting isn't access control for people, though. Sign-in still decides who can call the tools.